Priya coordinates volunteers for a community garden. Some days she needs to find a detail buried in one of her apps, some days she needs a task done right now, and every season she wants a recurring automation set up or changed. She dislikes building those automations by hand.

The IFTTT listing in the Claude marketplace says that once IFTTT is connected, Claude can do each of these things for the user. It can search the user's apps for information, execute tasks on demand, and create or update Applets, which are IFTTT's automations. For Priya, the lookup, the one-off task and the seasonal change to an Applet all become requests she makes to Claude. She adds the integration from claude.com/marketplace/plugins/ifttt using the "Add to Claude" link.